**Confirmation cue order for Claude Code theme sound**

`send`, `done`, `tool`, `compact`, `ask`, `error` is the order the Claude Desktop app follows to pick one cue when a user turns on theme sound or picks a volume. Cues are the short event sounds a Claude Code mod defines in the `sound` it passes to `$.theme.set` (v2.1.329 or later in the Code tab). The app plays the first cue in that order that the theme has. A theme whose only cue is `done` plays `done`, while a theme with both `send` and `done` plays `send`.